An IT admin discovers that a check her team committed to the repository never fired when a developer launched Claude Code from inside a nested directory. She wants to know where such checks should live so they hold every time.

Anthropic's AI-native SDLC playbook (August 21, 2026) separates hooks, scripts that run before Claude acts, into two homes. Team hooks go in `.claude/settings.json`, kept in git. Non-negotiable hooks go in managed settings, which the platform or IT admin owns and which individual engineers cannot switch off.

Her incident matches a limit the playbook warns about: a hook in project settings doesn't run if Claude starts in a subfolder. Any gate that must always hold, such as a production release gate, therefore belongs in managed settings rather than in the project's `.claude/settings.json`.